A property-listings company gives its research agent a custom tool that returns county permit records, each with a link to the full filing. During a test, the agent reads the link in the tool's output but doesn't manage to retrieve the page. The developer suspects that turning on async tools disabled web access.

Web fetch is supported in a Claude Managed Agents session with async tools (Managed Agents is in beta, under the header `managed-agents-2026-04-01`). One rule explains the symptom: a URL in a custom tool's result might not count as a URL that appeared in the session. The word is "might," so the design shouldn't depend on such links counting.

When the agent must fetch the filing, the application checks that the link is one it expects, such as the county's own site, and then sends it in a `user.message`.